**Q: Once hookify's list command has found my rule files, what information does it pull out of each one?**

Four frontmatter fields and a short piece of the message. The `/hookify:list` command, in the hookify plugin of Anthropic's claude-plugins-official repository, tells Claude to open every rule file it has found with the Read tool. From the frontmatter, the YAML block of settings in the rule's markdown file, Claude is instructed to extract `name`, `enabled`, `event` and `pattern`.

Each rule also has a message, the text shown when its pattern matches. The command asks for only the first 100 characters of that message, which serve as a preview in the listing.